Kofi keeps a hobby robotics repository on the same laptop as his work code. After signing in to his employer's organization from Claude Code, he opens the hobby project and finds that voice mode isn't available and that his claude.ai connectors are missing.

His employer manages Claude Code from the Enterprise Admin Console, and that sign-in covers the whole computer rather than one project. While Kofi is signed in to the organization, every Claude Code session on the laptop uses the organization's provider and settings, in any project, in the terminal and in VS Code. Four things aren't available during the sign-in: Remote Control, cloud sessions, voice mode, and connectors from his claude.ai account.

To get his own account back, Kofi runs `claude auth login` in a terminal and selects that account.